**Q: Am I right that company names stay on the resume even after the screener anonymizes it?**

You are. The hiring-screener skill in Anthropic's small-business plugin runs an anonymization pass before scoring, which sets aside details such as the candidate's name, photo, address and school names, but employers remain visible. The skill's fair-screening reference acknowledges that employer names carry some signal. It keeps them because a resume without the companies is unreadable and because the work described is the whole point. Claude is told to judge the work the candidate did at each company and to give the brand itself no weight in the score.